**Prompt evaluation before production: quantitative plus qualitative**

Prompt evaluation is the stage that determines whether a Claude legal summarization solution is ready to ship. Prompting often requires testing and optimization first. The quality of the summaries should be assessed through a systematic process that combines quantitative methods with qualitative ones. A strong empirical evaluation, built on the success criteria defined for the project, is what allows a developer to optimize the prompt.